Fatima keeps an inventory of every service login that her company's Claude Tag sessions rely on. She wants her setup script to log each new one and later show whether it has been used.

The beta Claude API endpoint Create Bundle Credential, `POST /v1/organizations/claude_tag/bundles/{bundle_id}/credentials`, adds a secret to a Claude Tag Bundle and returns a record she can log. The object has `type: "bundle_credential"` and an `id` starting with `apc_`. It also carries `bundle_id`, `display_name`, `allowed_hosts`, `path_prefixes`, `auth`, `read_only`, `created_at`, `updated_at` and `last_used_at`.

The `auth` part contains no secrets. For a `bearer` credential it lists only header names:

```json
"auth": {"type": "bearer", "headers": [{"name": "Authorization"}]}
```

`last_used_at` is the time the credential was last sent, and it is null when it never was. It can trail the last use, so Fatima should not treat it as exact.